Normalized connector names are what the connector usage endpoint of the Claude Enterprise Analytics API returns. That endpoint breaks down connector adoption for a Claude Enterprise organization, and the API reconciles the different spellings that one connector has across sources into a single name. The labels `atlassian_MCP`, `mcp-atlassian`, and `Atlassian MCP server`, for example, each come back as `atlassian`.